**Q: A customer profile without an industry in it seems incomplete to me. Shouldn't lead-finder always include one, just to be thorough?**

Not under the lead-finder skill's method. In Anthropic's Small Business plugin, lead-finder admits a dimension to the Ideal Customer Profile only when the top and bottom quartiles (the top 25% and bottom 25% of customers by value) genuinely differ on it. If both groups are evenly spread across industries, the skill tells Claude to say that industry is not part of the profile rather than include it for completeness. The skill's reference guide gives the reason: dimensions where top and bottom look the same make the profile look thorough and make the search worse.